Continue requests on a Claude API message thread (beta) carry only the messages added since the previous response. The list usually opens with a `user` message containing either the next user turn or the `tool_result` blocks that answer a `tool_use` in that response. The API doesn't compare incoming messages with the ones it already stored. A resent message can therefore show up twice in the conversation, or the request can fail. Starting the list with the previous response itself is one case that returns an error.